A follow-up such as "How do I get there from the airport?" only makes sense after an earlier answer. In the Anthropic Ruby SDK, a message thread (beta) holds that earlier answer on the server, so the follow-up is transmitted by itself and picks up from the last reply. Create the thread once with the model, token limit and `system_` prompt. If the conversation needs a tool loop, get one from `thread.tool_runner`. Ordinary turns go through `thread.send_message`.

```ruby
thread = client.beta.messages.thread(model: "claude-sonnet-5-6", max_tokens: 1024, system_: "You are a concise travel guide.")
thread.send_message({role: :user, content: "Name one thing to see in Lisbon."})
reply = thread.send_message({role: :user, content: "How do I get there from the airport?"})
```